**Q: I gave an outside reviewer Commenter access to my Claude artifact, but he says he can't leave a comment. What's going on?**

Check two things. People invited by email (a beta feature on Pro, Max, Ultra, Team, and Enterprise plans) can't comment on a sheet, and they can't comment on any artifact that's also shared with "Anyone with the link." Either one would explain it. Otherwise, invitees with "Commenter" or "Editor" access can comment, with limits: they can't mention people, and they don't get email notifications about comments. They also can't ask Claude in a comment. The exception is a doc, where invited people with "Editor" access can ask Claude in a comment.